**Keeping Claude from reading labeled Microsoft 365 content**

Organizations on Claude Enterprise plans are gaining a way to keep Claude from reading the content of certain Microsoft 365 files and email. Anthropic describes the exclusion as best-effort, and it is arriving through a public beta rollout. Which files and messages are excluded depends on the labels they carry: the organization chooses from its Microsoft Purview sensitivity labels.